`error.details.error_code` explains why the Admin API rejected the registration of a Google Cloud External Storage, Anthropic's record of a bucket for customer-owned storage in Enterprise Frontier Safeguards (beta). Three codes concern the organization:

- `provider_not_allowed`: customer-owned storage on Google Cloud Storage isn't available for your organization, so contact your Anthropic account team.
- `grant_required`: Anthropic hasn't approved your organization to use customer-owned storage.
- `organization_not_eligible`: Anthropic doesn't offer customer-owned storage to your organization, and the error's `message` gives the reason or refers you to your account team.